Permission to store credentials in plain text, given by `store.allow_unencrypted_credentials`, doesn't free every self-hosted Claude Managed Agents server on PostgreSQL from holding a key. Check four things: whether the database ever had a key, whether you run Docker Compose, whether `git.allowed_hostnames` is set, and whether OAuth credentials are stored with no secret manager. A yes to any one makes the key necessary. Encrypted credentials don't survive the loss or overwriting of the sole copy of that key, which is `store.credentials_encryption_key`.